Auto-connect is the Claude Code behavior that links interactive sessions to Remote Control as they start, enabled through **Enable Remote Control for all sessions** in `/config` or the `remoteControlAtStartup` settings key. It signs in using your own claude.ai account. As a result, any Remote Control session that it starts is listed only in the Claude apps of your account, such as claude.ai/code and the Claude mobile app. Auto-connecting a session gives nobody else access to it.